A chess-analysis site saved its assistant with a high reasoning setting. To compare models, the developer swapped in another one for a single run and assumed that the high setting would come along. It did not.

This is how Claude Managed Agents (beta) treats a per-session `model` override, which changes the model for one session and leaves the saved agent configuration alone. The override replaces the agent's `model` object in full. If the agent has `{"id": "claude-opus-5-6", "effort": "high"}`, its `effort` is not carried over to the overridden session.

To run at a specific effort level, the developer sets `effort` inside the override's own `model` object:

```json
{"id": "claude-opus-5-5", "effort": "high"}
```

With that object as the override, the comparison session uses `claude-opus-5-5` at the `high` effort level.